**The Agent Proxy restarted without errors, so I assume it found my hook?**

A clean start doesn't show that. If the hooks folder or the `request` file doesn't exist, the self-hosted Agent Proxy starts without a request hook and logs `agent_proxy_hook_missing`.

After the restart, open the proxy's log for that start and read through its `agent_proxy_listening` line. There should be no `agent_proxy_hook_missing` line in that stretch. If one is there, the proxy is running with no hook, so check the folder that `SELF_HOSTED_AGENT_PROXY_HOOKS_DIR` names and whether `request` is in it.